The alignment principles in the Pitch Agent's pitch-deck skill, from Anthropic's anthropics/financial-services repository, cover two arrangements of boxes on a slide. Vertically stacked boxes should have a consistent left margin position, bullet indentation, text start position and box width. Horizontally adjacent boxes should have a consistent top position, internal padding and height, with height matched where the content allows it.